**Q: I'm new to the commercial-legal plugin. What happens if a SaaS vendor's contract contains a term that my team has said it will never agree to?**

A separate skill routes it. In Anthropic's claude-for-legal repository, the saas-msa-review skill runs SaaS-specific checks on subscription agreements, covering terms such as auto-renewal, price escalation and subprocessors. Your team's playbook lives in `~/.claude/plugins/config/claude-for-legal/commercial-legal/CLAUDE.md`. If any of the SaaS-specific checks hits the team's "never accept" list or its escalation-trigger list in that file, the escalation-flagger skill routes the issue. The trigger therefore depends on what your own team recorded in those lists.